Brand suitability, inventory restrictions, exclusions and measurement coverage in Google Display & Video 360 (DV360) can be audited while targeting is left unchanged. The Claude marketplace plugin Display & Video 360 Skills - Automations.app lists a skill that audits those four areas "without changing targeting". Among the plugin's 12 AI agent skills, this is the one named `dv360-brand-suitability`.